Step one of an eval audit is confirming that the eval runs. For an eval of a Claude API application, there are two ways to do it: execute the eval once end-to-end on a handful of cases, or find a recent results file. A surprising number of discussions about eval quality concern code that does not currently run. Every later check is then made against the eval's actual code, config and data, and not against what its README describes.